ABC Legal's Claude Managed Agents setup relies on versioning and model flexibility, two capabilities that proved especially important at scale. Every push creates a new agent version with optimistic locking, and rollback is trivial. Swapping models is a one-line change. As of Anthropic's August 17, 2026 story, the company's default is Claude Sonnet for most agents, Claude Haiku for high-volume and fast tasks, and Claude Opus when deeper reasoning justifies the cost.